Setting up prompts, topics, locations or tags for tracking a brand across AI answer engines can be done from Claude, and so can maintaining saved views, brand facts, content pillars and tracked URLs. An authorized user can both create and manage each of these items. The capability is called workspace management, and it belongs to the AthenaHQ plugin for Claude.